# Questions and answers: terms, privacy and control in Claude for Teachers

These answers describe Claude for Teachers for U.S. K-12 schools and districts, as Anthropic presented it on August 28, 2026.

**Who accepts the agreements?**
A school or district administrator does. Setup consists of the administrator getting verified, accepting the K-12 terms and student data privacy agreement, and connecting the organization's email domain and single sign-on.

**Which party holds the terms once they are accepted?**
The school or district holds both the terms and the privacy agreement. Anthropic provides the documents, which are school- and district-level K-12 Terms and a Data Processing Agreement. One set of FERPA-aligned commitments therefore applies across the entire organization.

**Is Claude for Teachers data used to train models?**
No. Anthropic states that Claude for Teachers data is not used for model training purposes.

**What protects student information?**
According to Anthropic, student information is protected by its K-12 Data Processing Agreement.

**Who decides which staff have accounts?**
The administrators of the school or district manage the accounts, and adding and removing staff is part of that role. They also set policies and have a view of adoption across schools.

**What tools support that control?**
Anthropic's suite of Enterprise features goes to qualified schools and districts. Role-based access control and single sign-on are two examples.